**Keeping the reasoning trace away from the verifier**

Because seeing a solver's reasoning biases a verifier toward agreeing, as the math-olympiad README argues, that Claude Code plugin for competition math withholds the reasoning trace entirely when a solution is checked. All the verifier receives is the clean proof. Anthropic's math-olympiad plugin, from the `claude-plugins-official` marketplace, calls this technique context-isolated verification.